A mentor at a company that sells laundromat-management software is advising two colleagues. One is new to Claude and wants to be walked through how to build with it. The other has built with it before and is now responsible for shipping a common type of feature to paying customers. Sending both to the same place would shortchange one of them.

The newcomer fits the Claude Courses at https://academy.claude.com/courses, which give step-by-step lessons on building with Claude.

The colleague with a feature to ship fits the Claude use case guides, which go in depth on building common use cases with Claude for production. The overview at https://platform.claude.com/docs/en/about-claude/use-case-guides/overview is the entry point.

The distinction the mentor can pass along is one of purpose: the Courses teach building with Claude as stepwise lessons, while the use case guides are production guides organized around common use cases.